**Asking for slides is what triggers the Skill**

A user types a request for a presentation, and the application forwards it to `claude-opus-5-6` through the Claude Messages API with the code execution tool turned on and the `pptx` Agent Skill listed. Because the message is about a presentation, Claude determines that the PowerPoint Skill is relevant, with no manual matching by the developer. It goes on to read that Skill's complete instructions and afterward executes the Skill's code, which produces the deck. The step of reading the complete instructions is known as the second level of progressive disclosure.